**Omitting `speed` on a fallback entry versus sending `"speed": null`: same thing?**

Not under `server-side-fallback-2026-07-01`, the newer beta for server-side fallback on the Claude API. Leaving the key out lets the attempt take the request's value if the model supports it. `null` unsets the value, so the attempt gets the fallback model's default.

```json
{"model": "<permitted fallback model ID>", "speed": null}
```

`max_tokens` is the exception, since `null` there counts as not set. Under `server-side-fallback-2026-06-01`, `null` on an entry always counts as not set.

Check your serializer if you use the 2026-07-01 beta. A client library that writes unset fields as `null` clears these settings on every entry. The SDK omits unset fields, so it doesn't have this problem.